An on-call helper for a hosting company keeps an outage timeline across several chats, and the engineers want the newest event at the top. The developer is unsure whether a line number means "before" or "after" that line.

With the Claude API memory tool, available on models such as `claude-opus-5-6`, this is the `insert` command. The text in `insert_text` goes after line `insert_line` of the file at `path`. A value of `2` places it below the second line, and `0` places it at the beginning of the file:

```json
{
  "command": "insert",
  "path": "/memories/outage.txt",
  "insert_line": 0,
  "insert_text": "- 14:20 Database failover finished\n"
}
```

Claude only requests the operation, and the application's handler writes to its own storage. Once the text is in, the recommended `tool_result` string is `The file {path} has been edited.`